The Today panel is the first panel of the Operations Command Center, the dashboard written by the morning-plant-pulse skill in Anthropic's Claude for Manufacturing plugin. Its order matches the morning report in the daily-production-report skill. Safety lines and safety-flagged diagnosis records come first, then "Blocked — safety status unknown" records, the freshness banner, today's actions, output against plan, OEE (overall equipment effectiveness), downtime, priced losses, exceptions and data problems. "Checked, nothing wrong" is the eleventh and last item.